Under five days was how long a new engineer needed to ship a first code change at Tribe AI, down from three to four months between joining and a first pull request. The account comes from CTO Pooja Brown in Anthropic's case study on the company. She credited the change to context: "frontier models like Claude have given us the tools and access to give engineers the right context they need to be productive in their jobs."